**Q: How can the script behind my Claude Code plugin hook find out where the plugin lives, or read settings the user entered?**

Read them from environment variables. Claude Code gives every plugin hook process these:

- `CLAUDE_PLUGIN_ROOT`
- `CLAUDE_PLUGIN_DATA`
- `CLAUDE_PLUGIN_OPTION_<KEY>`, one for each user configuration value

User configuration values are the `userConfig` values in the plugin's manifest that Claude Code prompts the user for. Because all of these arrive in the environment, you don't have to pass them on the command line. A bundled script such as `scripts/format.sh` can use them directly:

```bash
echo "$CLAUDE_PLUGIN_ROOT"
echo "$CLAUDE_PLUGIN_DATA"
```